**Missing `iss`, valid `state`: tell Claude?**

*Connector sign-up with Claude. The callback's `state` finds a saved Claude request, so I do have Claude's `redirect_uri`. But `iss` is absent. Can I send `server_error` there?*

No. In this beta flow, when the callback from your sign-in request to `auth.claude.com` has a missing or wrong `iss`, the browser goes to an error page on your own site. Don't redirect to Claude's `redirect_uri`, even though you can look it up.

The same handling applies to a second case: a returned `state` that matches neither a saved request from Claude nor a flow that your own product started. Either condition alone is enough to send the person to your error page.